**How to Send Tool Results Back to Claude on Amazon Bedrock (Python)**

These steps begin at the point where Claude, called through Amazon Bedrock, has answered a user's question with a request to use a tool. They use the Python helper functions from Claude Academy's Amazon Bedrock course: `add_assistant_message()`, `run_tools()`, `add_user_message()` and `chat()`. The list `messages` holds the conversation history, and `parts` holds the parts of Claude's response.

**Step 1: Record Claude's request.** Claude's first response is an assistant message with a text part and a `toolUse` part, which is the request to run a tool. Add it to `messages` with `add_assistant_message()` before any results go in, so the history stays complete.

**Step 2: Run the tools.** Pass the response parts to `run_tools()`. It processes every tool use request Claude made and builds a correctly formatted tool result part for each one.

**Step 3: Add the results as a user message.** All the tool result parts travel together in a message with the user role. One line covers this step and the previous one:

```python
add_user_message(messages, run_tools(parts))
```

**Step 4: Call Claude again.** The final request needs two things: the full message history, which now runs user → assistant → user, and the original tool schemas. In the course example, the single tool is `get_current_datetime`, described by `get_current_datetime_schema`:

```python
text, parts = chat(messages, tools=[get_current_datetime_schema])
```

Claude now has the question, its own tool request, the tool's output and the definition of the tool, so it can give the user a complete, informed response.